Five mistakes can derail Claude while it helps a small business with a job post or offer letter: skipping a check of the DocuSign login state, entering the browser without the candidate's details, asking again for context already given, enlarging the user's format without saying so, and making up pay figures. These five are catalogued in `small-business/skills/job-post-builder/reference/gotchas.md`, the pitfalls file of the job-post-builder skill. That skill ships in Anthropic's small-business plugin, kept in the anthropics/knowledge-work-plugins repository on GitHub.